**Why do users have to approve our Bedrock settings?**

*Hi all! We push Amazon Bedrock settings for Claude Desktop on 3P from a bootstrap server, and some values don't take effect until the user approves them. I thought admin-delivered settings applied automatically?*

Not for consent-required keys, which include `inferenceBedrockBaseUrl`, `inferenceBedrockSsoStartUrl`, `inferenceBedrockSsoRegion` and `inferenceBedrockSsoAccountId`. When a bootstrap server delivers one of these values, it applies only after the user approves it.

The exception is a bootstrap server whose address was set by machine-scoped device management; its values skip the approval. The `trustBootstrapDelivery` key overrides this default behavior.

Delivery channel is what matters here. The same keys need no approval when you set them in an MDM profile, the local configuration file or the Enterprise Admin Console.